To adjust spend controls or open every analytics view in a Claude Enterprise organization with usage-based billing, a person needs one of two roles, Owner or Primary Owner. Enabling the Analytics API (the way to pull the same analytics into other tools as data) is more restricted. An Owner cannot switch it on or generate its key, and has to leave both steps to the Primary Owner.